**Clearing extended thinking alongside tool results**

Extended-thinking blocks can be cleared from an agent's context on the Claude API, just as old tool outputs can. A developer who already configures `clear_tool_uses_20250919` will recognize the setup, because the config shape matches and the `type` differs. Order matters when the two are combined: the thinking edit has to come first in the `edits` array, ahead of the tool edit. That thinking edit is `clear_thinking_20251015`, placed as in this Python outline of the ordering:

```python
"edits": [
    {"type": "clear_thinking_20251015"},   # must be first
    {"type": "clear_tool_uses_20250919"},
]
```